**How to prepare a Claude Code plugin for distribution**

These steps follow the best practices in the manifest reference of the plugin-structure skill, which ships in the plugin-dev plugin of anthropics/claude-plugins-official. The manifest is the plugin's `plugin.json` file, kept in `.claude-plugin/` at the plugin root.

1. **Finish the metadata before publishing.** The reference wants all fields filled. Its metadata advice gives a reason for each item:
   - Always include a version, so that changes and updates can be tracked.
   - Write a clear description, so that users understand the plugin's purpose.
   - Give contact information, so that users can get support.
   - Link to documentation, which reduces the support burden.
   - Pick a license that matches the goals of the project.
2. **Validate the manifest.** Run `plugin.json` through validation tools before release.
3. **Test on a clean install.** The purpose is to confirm that the plugin works without your development environment around it.
4. **Add a README.** It should document how to install the plugin and how to use it.
5. **Add a LICENSE file.** It belongs in the plugin root.

The license therefore appears twice in this procedure. You choose it as metadata in step 1, where the manifest can record it in a line such as `"license": "Apache-2.0"`, and you include the LICENSE file itself in step 5. Documentation is handled in two places as well, once as a link in the manifest and once as the README that travels with the plugin.